Dana's Claude Code plugin for database migrations has collected forty test prompts in a spreadsheet, and she wants them in the repository, sorted by topic.

`claude plugin eval` (Claude Code v2.1.269 or later) reads its suite from the plugin's eval directory, which is `evals/` unless she configured another. Everything the suite can contain lives under it, with one directory per case. A directory counts as a case when it holds a `prompt.md` or a `case.yaml`. To group cases, she nests them under a directory that holds neither file:

```text
evals/
└── rollback/
    ├── drop-column/
    │   ├── prompt.md
    │   └── graders/
    │       └── safe-order.md
    └── rename-table/
        ├── prompt.md
        └── graders/
            └── safe-order.md
```

Here `rollback/` is only a group, while `drop-column/` and `rename-table/` are cases. Each case needs at least one grader, a pass/fail check on what Claude produced, or it fails to load.